Eight categories describe what a user can do with an SAP HANA database from Claude Code through one marketplace plugin. Two of them concern database structure: schema exploration and object inspection. The remaining six are data tools, performance monitoring, security, backup & recovery, system administration and developer tools. This eight-part breakdown comes from the Claude marketplace listing for the SAP HANA CLI plugin.